Code Review is a managed service that reviews every pull request on GitHub for your organization. An Owner or a Claude Ship admin turns it on. Despite the similar name, it is separate from the `/code-review` command in Claude Code, which you type at the prompt and which reviews your branch's changes in your own session, on any plan.